ZDR, short for zero data retention, has the status "Not eligible" for async tools in Claude Managed Agents. Async tools are the beta feature that allows an agent to keep working while its tool calls are in progress. Exactly one case is excepted: self-hosted Managed Agents under Legacy ZDR. Both parts of that condition matter, the self-hosted setup and the Legacy ZDR terms. Sessions are stateful resources, and their transcripts persist until the developer deletes them.